**Q: I heard that in JetBrains's tests Claude Fable 5 reached solutions in fewer steps than Opus 4.8. Is that true, and where did the difference show up?**

True, as JetBrains CTO Vladislav Tankov reported it in an interview Anthropic published on August 13, 2026. Claude Fable 5 needed about 22% fewer steps than Opus 4.8 to reach a solution, so it got to working code with less trial and error. Tankov pointed to Java tasks as a case of effort going to the right places. Opus 4.8 repeatedly tried to pull in outside resources that almost never help in JetBrains's environment, while Claude Fable 5 skipped that entirely and worked with the code in front of it.